Hoping Claude will guess your preferred format, your limits or your wish for extra work is a weak strategy with current models such as Claude Haiku 4.5 and Claude 4.6 or later. Write those things into the prompt instead: describe the result, set out its format and constraints, and ask outright for whatever exceeds the strict requirements of the task. This habit is Anthropic's "Be clear and direct" principle.